**`--aws-sigv4` in a cURL request to Claude on Bedrock**

`--aws-sigv4 "aws:amz:us-west-2:bedrock"` is the cURL option that signs a request to Claude on Amazon Bedrock's `bedrock-runtime` endpoint in `us-west-2`. It works alongside `-u`, which supplies the access key ID and secret access key, and the `x-amz-security-token` header, which carries the session token. In this US regional call, the URL names the model and the JSON body holds `anthropic_version`, `max_tokens` and `messages`:

```bash
curl https://bedrock-runtime.us-west-2.amazonaws.com/model/us.anthropic.claude-opus-5-6/invoke \
  --aws-sigv4 "aws:amz:us-west-2:bedrock" \
  -u "$AWS_ACCESS_KEY_ID:$AWS_SECRET_ACCESS_KEY" \
  -H "x-amz-security-token: $AWS_SESSION_TOKEN" \
  -H "content-type: application/json" \
  -d '{
    "anthropic_version": "bedrock-2023-05-31",
    "max_tokens": 1024,
    "messages": [{"role": "user", "content": "Hello, world"}]
  }'
```